**Q: I'm a wet-lab biologist and I've honestly never touched an AI tool. My colleague says the Claude Academy science course is really for bioinformatics people who code. Should I skip it?**

Your colleague has the audience too narrow. AI Fluency for Scientists, the beta course on Claude Academy, is aimed at working scientists in the life sciences, and that explicitly covers three kinds of work: bench, computational and clinical. A bench biologist is squarely in the intended group, alongside computational researchers and clinical scientists. Prior AI experience is not required either, so never having used an AI tool does not rule you out.